Three polling routines sit in Yuki's plan for an MCP client library: one for slow tools, one for slow resources and one for slow prompts. She wonders whether she really has to write and test all of them.

Under SEP-1686 (Tasks), the Model Context Protocol proposal created 2025-10-20, one routine is enough. A task is a request tagged with a task ID so that its state and result can be queried later. The proposal defines a single set of task management methods, `tasks/get` and `tasks/result`, that works uniformly across all request types. No separate async patterns exist for tools, resources and prompts, so Yuki's library checks status with `tasks/get` and retrieves the outcome with `tasks/result` whatever the original request was.

This is the design of the experimental tasks feature in the `2025-11-25` specification; the draft specification relocates tasks to the `io.modelcontextprotocol/tasks` extension (SEP-2663).